Having just typed a long file path into the Claude app's settings, Wei, a help desk technician, would like to catch a mistake now, before restarting the app and handing the laptop back to its owner.

Claude Desktop on 3P (19.9903.0 or later) includes a check for that. Wei is connecting to Claude Models on Google Cloud (Anthropic managed), the Claude API that Anthropic runs and Google Cloud bills, using a credentials file. In the window at **Developer > Configure Third-Party Inference…**, Wei clicks **Test connection**. Once the test passes, the remaining clicks are **Apply Changes** and **Save & Restart**.

The same order applies to gcloud sign-in and to a helper script. In-app Google sign-in is the exception: **Test connection** can't check it, so that method is confirmed by applying, restarting, signing in and getting a reply from Claude.